Force pushes are possible for agents in self-hosted Claude Managed Agents on every branch that you allow them to push to, and a force push can erase that branch's history. The self-hosted server can't block one; only the Git host can. Important branches therefore need to be protected on the Git host itself.